To optimize for both quality and cost, a website-building platform split its work among Claude models instead of relying on one. Lighter jobs tuned for speed and cost went to Claude Haiku 4.5, while the production-ready HTML, CSS and JavaScript came from Claude Sonnet 4.5. Deep research, along with strategic choices about site architecture and user flows, was assigned to Claude Opus 4.6. This was the routing Rocket used at the time of Anthropic's case study.